**Pre-flight checklist for a cache keep-alive on Claude Fable and Mythos models**

This checklist covers Claude Fable 5.2, Claude Fable 5.1, Claude Mythos 5.2 and Claude Mythos 5.1. A keep-alive is a repeat of the previous request with `max_tokens: 0`, sent during idle time just before a 5-minute prompt cache entry would expire. It resets the entry's timer, produces no output tokens and bills only a cheap cache read. Some request shapes are rejected with `max_tokens: 0`, so check these four items first.

1. **Is `stream: true` set?** Turn it off for this one call, because `stream: true` and `max_tokens: 0` are rejected together. The cache still matches, since streaming is a transport option and forms no part of the cached prefix.
2. **Does the request use structured outputs (`output_config.format`)?** If so, it cannot be reshaped into a keep-alive. Bridge gaps of 5-60 minutes with the 1-hour TTL instead.
3. **Does it run inside a Message Batches request?** The same answer applies: `max_tokens: 0` is rejected there, so use the 1-hour TTL.
4. **What about forced `tool_choice` or `thinking.type: "enabled"`?** Both are also rejected alongside `max_tokens: 0`, but on these four models each already returns a 400 error in any request. A request that succeeded earlier cannot contain them, so no handling is needed.

In Python, the reshaping takes two lines when the previous request's parameters are stored in a dictionary named `last_request`:

```python
keepalive = {**last_request, "max_tokens": 0}
keepalive.pop("stream", None)
```

For items 2 and 3, the fallback is this marker on the cached block:

```json
"cache_control": {"type": "ephemeral", "ttl": "1h"}
```